A logistics company runs route-planning agents on its own self-hosted Claude Managed Agents servers, with one deployment on Amazon Bedrock and another behind a model gateway it operates. A Claude model has come out since the servers' release, and the team wants one checklist for both deployments.

One checklist won't cover both, because the steps follow `inference.provider`, the setting that decides where model calls go:

| `inference.provider` | Step for a model newer than the server's release |
| --- | --- |
| `anthropic` or `bedrock` | Usually nothing |
| `vertex` or `foundry` | Add the model to `model_id_overrides` |
| `gateway` | Add the model to `model_map` |

The Bedrock deployment therefore usually needs no edit, while the gateway deployment needs a `model_map` addition. Whenever a setting changes, restart the servers. Self-hosted Claude Managed Agents is available by requesting access through an Anthropic account team.